**Budgeting a research agent on Claude Managed Agents, roughly 3,000 web searches a month. Special rate for sessions?**

There's no special rate. A web search triggered inside a Claude Managed Agents session costs the standard $10 USD per 1,000 searches, the same price that web search has on the Claude API. At 3,000 searches, that is $30 USD for the month in search fees.

Add that figure to the session's other charges: tokens at the model's standard rates and session runtime at $0.08 USD per session-hour. Under web search pricing, each search counts as one use no matter how many results come back, a search that fails with an error isn't billed, and the search results count as input tokens. Sessions on Amazon Bedrock are billed by AWS, where these rates don't apply.